An eval comparison is invalid if a provider fallback or capacity reroute quietly served a different model than the one requested. Runners built with the `/claude-api build-eval` workflow for Claude apps guard against this by recording the response's own `model` value on every results row and failing the attempt loudly on a mismatch. The only tolerated difference is a model alias resolving to its documented snapshot. Some fallbacks leave no trace in the response, so aggregate figures should also be compared with usage or billing records if the provider offers them.